**Q: I ran `pip install llama-index` and figured that covers everything for the Claude Cookbook RAG example. That's the only install, right?**

No, it's one of three. The Claude Cookbook Python notebook "RAG pipeline with LlamaIndex" (March 1, 2024), which builds a basic retrieval-augmented generation pipeline, also installs a package for the Anthropic LLM and another for Hugging Face embeddings:

```python
%pip install llama-index
%pip install llama-index-llms-anthropic
%pip install llama-index-embeddings-huggingface
```

The two extra packages match imports that come later. The notebook takes its `Anthropic` class from `llama_index.llms.anthropic` to use Claude Opus 5.5, and `HuggingFaceEmbedding` from `llama_index.embeddings.huggingface` to load the `BAAI/bge-base-en-v1.5` embedding model.